**`pause_turn` and the Python SDK's `tool_runner`**

`stop_reason == "pause_turn"` is the value the Claude API returns when it pauses a very long turn on the server side. As of the Claude Cookbook zoom-tool recipe (November 22, 2025), the Anthropic Python SDK's `client.beta.messages.tool_runner`, which executes tools and feeds their results back to the model, did not resume such turns. The calling code has to replay the transcript with the paused assistant message appended and start a new runner. The recipe allows five passes and omits nothing else from the runner's arguments:

```python
for _reentry in range(5):
    runner = client.beta.messages.tool_runner(
        model=model,
        max_tokens=8192,
        tools=[zoom],
        messages=messages,
        max_iterations=20,
    )
    final = runner.until_done()
    if final.stop_reason != "pause_turn":
        break
    snapshot = {}
    runner.set_messages_params(lambda params, _out=snapshot: (_out.update(params), params)[1])
    messages = [*snapshot["messages"], {"role": "assistant", "content": final.content}]
```